**Geography and the price of a Claude token**

Two different mechanisms raise the price of Claude when inference is tied to a location, and which one applies depends on the platform.

The first mechanism is the endpoint type. On Amazon Bedrock and on Claude Models on Google Cloud (Google managed), both operated by the cloud partner, a global endpoint sets the reference price. Beginning with Claude Sonnet 4.5, Claude Haiku 4.5 and Claude Opus 4.5, regional and multi-region endpoints cost 10 percent more than that reference.

The Google-managed platform has three types. Global endpoints and multi-region endpoints are offered from those three models onward, and a multi-region endpoint routes dynamically while staying inside one geographic area. Regional endpoints are offered for Claude Sonnet 4.6 and earlier models.

Because the partners invoice this usage, they also publish the official prices. Google lists them at cloud.google.com/vertex-ai/generative-ai/pricing#claude-models, and AWS lists Bedrock prices at aws.amazon.com/bedrock/pricing/.

The second mechanism is a parameter. Claude Platform on AWS, which Anthropic operates, prices Claude 4.6 and later models according to `inference_geo`:

| Value | Price |
| --- | --- |
| `inference_geo: "global"` (default) | Standard pricing |
| `inference_geo: "us"` | 1.1x multiplier |

The two mechanisms start at different model generations: 4.5 for the endpoint premium and 4.6 for the `inference_geo` multiplier.

The first-party Claude API is global by default. Its data residency options are priced under their own terms, separately from the partner endpoint premium.